An in-house lawyer at a logistics company has just learned that her employer is buying a smaller competitor. The target's contracts are arriving in bulk, and she wants a ready list of questions to ask of each one instead of inventing a spreadsheet from nothing.

The Corporate Counsel plugin (corporate-legal) in Anthropic's claude-for-legal GitHub repository has such a list. Its tabular-review skill includes `references/ma-diligence-columns.md`, which defines the "M&A Diligence — Standard" schema, the default set of columns for a buy-side review of a target's contracts.

The file describes the schema as "a starting point, not a checklist." She begins with the default columns and then adds or cuts them for this deal, because the purchase agreement's reps and the request list drive what actually matters.